**How to roll out passthrough user profiles to customers who are already active**

These steps are for a Claude API integration whose customers are companies that buy API access from you. Each company gets a user profile with `access_type` set to `passthrough`, and its `uprof_` ID lets Anthropic separate that company's traffic from the rest.

1. **Create each profile and save the returned ID.** Call `POST /v1/user_profiles`. A timeout can trigger an SDK retry and produce a second profile from the same call. Keep only the ID the response gives you. The spare does no harm and can be deleted.

2. **Start sending the ID without waiting for conversations to end.** Put it in the `anthropic-user-profile-id` header. Conversations in progress change from no ID to a `passthrough` ID, so the API may drop their earlier thinking blocks, which hold reasoning from previous turns. This is anticipated, and you should send the ID regardless.

3. **Expect `404` errors on message threads.** Continuing a message thread across the change returns `404`. The SDK thread helper replays the conversation in a new thread.

4. **Let usage data arrive.** It typically appears within 4 hours, with 24 hours as the upper bound.

5. **Measure a short window after launch.** Query the usage endpoint of the Usage and Cost Analytics API (beta) with `group_by[]=user_profile_id`. One recent day works well; long ranges risk a timeout and include traffic from before the rollout.

6. **Read the `null` row carefully.** It holds usage that named no profile, including non-request usage such as code execution container time. Group by `product` too and ignore rows with a `null` product. If `null` is the only row, the report might be omitting your profiles, so verify another way, for example on the **Logs** page in the Claude Console.